**One of our employees owns a Plugin personally. As a Claude Enterprise admin with an Admin API key, I assumed I could remove its installation setting through the API like any other Plugin. Can I?**

Not with the Remove Plugin Installation Setting endpoint. `DELETE /v1/organizations/plugins/{plugin_id}/installation_settings/{target}` acts only on Plugins that the organization owns. Pointed at a member-owned Plugin, it returns 404, and having the required `write:plugins` scope on your Admin API key does not change that result.

Keep in mind that 404 has a second meaning on this endpoint: an organization-owned Plugin gets the same status when the target, either `organization` or an RBAC Group's ID, holds no setting of its own.